**On/off environment variables in Claude Code**

Claude Code environment variables that toggle a behavior recognize four values for each state. Setting `1`, `true`, `yes`, or `on` turns the behavior on, and setting `0`, `false`, `no`, or `off` turns it off. Casing does not matter, so `TRUE` and `true` are equivalent. Some variables do not follow this pattern: they check only whether they are set at all, which means that any non-empty value, even `0`, enables them. `DISABLE_TELEMETRY` is one of those exceptions.